**Q: After the direct costs are broken out, how does the initiating-coverage skill tie them back to sales in the Excel model?**

Through three instructions grouped under "Link to revenue." They appear in Step 3 of Task 2, the financial modeling workflow of the initiating-coverage skill in the equity-research plugin of Anthropic's financial-services repository. Claude is told first to calculate COGS (cost of goods sold, or cost of revenue) as a % of revenue. It then models gross margin by year, and it links the work to the Assumptions tab. This linking follows the breakdown of COGS into product costs, shipping and logistics, service delivery costs and other direct costs.